# Worked example: decoding a row from the Snowflake SQL API v2

The snowflake-api skill in Anthropic's claude-tag-plugins repository explains how result cells are encoded. Suppose a query returns six columns, whose `rowType[]` entries (the column descriptions in `resultSetMetaData`) have the types `fixed`, `boolean`, `date`, `time`, `timestamp_tz` and `text`. One row of `data` looks like this:

```json
["42", "true", "18262", "82919.000000000", "1616173619.000000000 1500", null]
```

Every cell is a JSON string whatever the column type, with NULL as the exception, so the `type` determines how to read it.

1. `"42"` is a numeric string. `fixed` covers DECIMAL, NUMBER and INT, and `real`, which covers FLOAT and DOUBLE, is encoded the same way.
2. `"true"` is a boolean, always written `"true"` or `"false"`.
3. `"18262"` is a `date`, meaning 18262 whole days since the epoch.
4. `"82919.000000000"` is a `time`, counted in seconds since midnight with 9 decimal places. The types `timestamp_ltz` and `timestamp_ntz` use the same format but count from the epoch.
5. The `timestamp_tz` cell has seconds since the epoch, a space and an encoded offset. Subtracting 1440 from 1500 gives 60 minutes, which is `+0100`.
6. The `text` (VARCHAR/STRING) cell is SQL NULL, shown as JSON `null`. With `nullable=false` it would be the string `"null"`.

Other columns could be `binary`, which arrives as hex, or `variant`, `object` and `array`, which arrive as JSON strings needing a second parse, for example another `jq` pass. The remaining possible types are `geography`, `geometry` and `vector`.